**Opus or Sonnet for everyday work in Claude Code?**

*A coworker told me to do all my coding on Sonnet and treat Opus as a last resort. Is that right?*

The recommended order runs the other way. In Claude Code, begin with Opus for most coding and for other work that is complex and takes multiple steps. Move to Sonnet, which costs less than Opus, when the task is lighter and well scoped.

Your coworker does have a point about cost. On API or cloud-provider plans, unexpectedly high spend usually traces back to long sessions that were never cleared or to Opus left as the default model, so match the model to the job. In the terminal, `/model` switches between them.